$2000 per month is the most discounted prepaid credit that an individual Claude subscriber can buy. The figure applies equally to Pro, Max, and Ultra plans. Past that amount, the subscriber pays standard rates for further usage, with no discount. This ceiling is the monthly limit on usage bundles for individual plans; Team plans have a separate limit of $3000.